**We set workspace rate limits through Anthropic's Admin API and log the `group_type` from the response as confirmation. Does that survive the move to version 2026-10-21?**

That log line needs editing. Claude API version `2026-10-21` removed `group_type` from the response to setting a workspace's rate limits. The replacement is `group.type`, meaning the `type` field under `group`.

The same removal hit two other places in the Admin API: organization rate-limit entries and workspace rate-limit entries. If you also read limits back, at either level, change those reads along with the confirmation log. In Python, where `entry` is one parsed rate-limit entry:

```python
# earlier versions
entry["group_type"]

# anthropic-version: 2026-10-21
entry["group"]["type"]
```

All three spots use `group.type` once your requests send `anthropic-version: 2026-10-21`.